A market research company shares one configuration template across everything it runs: direct API calls on several clouds and a long-running agent in Claude Managed Agents. The template includes `speed: "fast"`, and the company is upgrading from Claude Opus 5.5 to Claude Fable 5.2.

That setting turns on fast mode, and it can't be copied everywhere. When migrating to Claude Fable 5.2 or Claude Mythos 5.2, remove `speed: "fast"` in Claude Managed Agents, where it appears in the agent's `model` object.

For Messages API requests, the answer depends on where they are sent. Check fast mode availability for the target model on each platform and hosting option. Keep the setting only where that model is listed, as Claude Fable 5.2 is on the Claude API, and delete it elsewhere. The shared template has to make `speed` conditional.